**Q: Can users have Claude rewrite their Instructions for Claude from inside a conversation? And as the admin, can I block that?**

Yes to both. In Claude Desktop 20.10192.0 or later on third-party (3P), a user can ask Claude in a task or a chat to change the **Instructions for Claude** text, which otherwise is edited in **Settings > Your Claude**. Claude shows the proposed change on a card, and the app saves it only when the user clicks **Apply**. The feature isn't available in a HIPAA-ready organization on the Enterprise Admin Console.

To turn it off for your deployment, add `mcp__cowork__propose_setting_change` to the `disabledBuiltinTools` configuration key.